Oskar is writing a test fixture for a sailing club's weather assistant and needs to know exactly what a correct reply from his tool looks like on the wire.

His tool, `get_weather_data`, follows the Model Context Protocol (MCP) specification 2026-07-28. Its `outputSchema` is an object requiring `temperature` (a number, in celsius), `conditions` (a string) and `humidity` (a number, a percentage). A valid JSON-RPC response is:

```json
{
  "jsonrpc": "2.0",
  "id": 5,
  "result": {
    "resultType": "complete",
    "content": [
      {
        "type": "text",
        "text": "{\"temperature\": 22.5, \"conditions\": \"Partly cloudy\", \"humidity\": 65}"
      }
    ],
    "structuredContent": {
      "temperature": 22.5,
      "conditions": "Partly cloudy",
      "humidity": 65
    }
  }
}
```

The `structuredContent` object contains all three required properties and so matches the schema, while `content` repeats the same data as serialized JSON in a text item.